How risk is calibrated, how demand letters are approached, what stance discovery takes and how a chronology is built all change with the side a lawyer represents. For that reason /demand-draft, /demand-received, /subpoena-triage, /chronology and /claim-chart in Anthropic's litigation-legal plugin rely on a setup answer: plaintiff/claimant, defense/respondent, both, or varies by matter. The user gives it immediately after stating their role, when the cold-start-interview skill in anthropics/claude-for-legal asks which side they mostly represent.